Papermark's plugin for Claude accepts requests in natural language. According to its Claude marketplace listing, a user can ask Claude to create data room structures, upload documents and new versions, and search across files. Claude can also be asked to generate secure share links that carry expiration dates, NDAs and dynamic watermarks. A data room, in Papermark's terms, is a secure workspace where deal teams manage documents.